A beekeeping co-op keeps hive inspections in a desktop table, and its agent must select rows 4 through 30. The developer's workaround starts a timer that keeps Shift pressed for two seconds and hopes the click lands in time.

The Claude API's computer use toolset (`computer_toolset_20260801`, on models such as Claude Opus 5.5) puts the modifier on the click itself. To extend a selection, the call looks like this:

```json
{
  "type": "tool_use",
  "id": "toolu_01Qg8m3XqC5aRy7tD2eS4jUg",
  "name": "left_click",
  "toolset_name": "computer",
  "input": { "coordinate": [500, 300], "text": "shift" }
}
```

The optional `text` accepts `shift`, `ctrl`, `alt`, `super` (the Command or Windows key), or a `+`-joined combination such as `ctrl+shift`. The application holds those keys only for that one click, or for that one scroll when `text` comes on a `scroll` call. This differs from `hold_key`, which keeps a key down for a given duration.